An Android app built on the Zoom Video SDK and the token logic on its backend should not follow different release families. Keeping the two matched to the same one is a compatibility recommendation found in the Android versioning reference of the Zoom plugin for Claude, a partner-built plugin in the GitHub repository anthropics/knowledge-work-plugins.